# Worked example: writing the README for a new breakout

An author wants an agent for a job that falls outside chief-of-staff, customer-support, SRE and account intelligence, the use cases that Anthropic's agent-sdk-workshop repository already covers. The way forward is a new breakout, an agent that attendees run and iterate on. She calls it `my-agent` and opens its `README.md` before she touches any config.

Her first notes capture the scenario design. She states the agent's job in one sentence, on the model of "Diagnoses production incidents". She lists the data it needs by picturing the screen of a human doing that job. Last, she describes the judgment call: a case where the obvious move is wrong and a well-prompted agent catches the mistake. Every good breakout has one, and it is the goal that attendees iterate toward.

With the mock data and starting config in place, she completes the README in six parts:

1. A single paragraph on what the agent does.
2. **The scenario**: what the mock data contains and what the setup is.
3. **How to run**: `./workshop breakout my-agent`.
4. **What to tinker with**: specific things to try, such as a sub-agent to add or a way to tweak the prompt.
5. **Good test prompts**: 3-5 of them, exercising different parts of the scenario.
6. **The edge case to watch**: an explanation of the judgment test, setting what a lazy agent does against what a well-prompted one does.

The sixth part grows directly out of the judgment call she wrote down at the start.